**Decision guide: Claude Code Remote Control or a cloud session?**

Both options appear in the same claude.ai/code interface, so the screen won't settle the choice. What separates them is the place where the session executes. Remote Control runs on your machine, which keeps your local MCP servers, tools, and project configuration available. A cloud session runs on cloud infrastructure, which Anthropic manages by default.

**Are you partway through local work and about to switch devices?** Use Remote Control. It is available on Pro, Max, Ultra, Team, and Enterprise plans, not with API keys, and on Team and Enterprise an Owner must enable it first. Your computer has to stay on with the `claude` process running.

**Do you want to skip local setup, work on a repository you haven't cloned, or run several tasks in parallel?** Use a cloud session. Any one of those three reasons points there.

**Does the cloud session have to run inside your network?** Use a self-hosted environment, which places cloud sessions on your organization's infrastructure. Setup means deploying runners, on Team and Enterprise plans. After that, you start a cloud session and pick your organization's environment.

**Do you need mostly cloud work with an occasional local task?** Use a Claude Code project, which combines the two models. The threads of a project run in the cloud. When you ask for a thread on your computer, the project uses Remote Control to run it there.